Habit tells a developer on a bike-share maintenance tool to add `exit 1` wherever an error shows up. She is about to do that in the shell loop that follows her repair-scheduling agent's Claude Managed Agents session.

For a `session.error` event on `ant beta:sessions:events stream`, exiting is the wrong reaction, because the session may retry. The loop should print the error and go on reading.

The text lives at `error.message`. If the Anthropic CLI stream is opened with `--transform '{type,text:content.#(type=="text").text,err:error.message}'`, it arrives as `err`, and the `case` branch contains no `break` or `exit`:

```sh
session.error) printf '\n[Error: %s]\n' "$(jq -r '.err // "unknown"' <<<"$event")" ;;
```

Leaving the loop is reserved for `session.status_idle` and `session.status_terminated`. The loop as a whole needs `jq` and `ant` 2.14.1 or later.